`claude_code_key_creator_not_member` and `organization_on_hold` are the two specific error codes listed for the Claude API's Get Skill Version endpoint, `GET /v1/skills/{skill_id}/versions/{version}`. Each arrives with HTTP status 400. They are not the only possible failures: like any method of the Claude API, this endpoint can also return the general HTTP errors.